**Data dictionary: loading Claude's legacy reports into a warehouse**

These notes accompany tables filled from the Usage and Cost API, the legacy reporting API for Claude Console organizations. Its usage endpoint is `/v1/organizations/usage_report/messages` and its cost endpoint is `/v1/organizations/cost_report`.

| Value | Where it comes from | How to read it |
| --- | --- | --- |
| Cost amount | Cost endpoint | A decimal string in USD cents |
| `model`, `inference_geo` | Cost endpoint, grouped by `description` | Parsed fields included with that grouping |
| `workspace_id` | Both endpoints | `null` stands for the default workspace |
| `api_key_id` | Usage endpoint | `null` for playground usage |
| `svac_...` | Usage endpoint | A service account, possibly Anthropic-managed |

**Amounts.** The cost endpoint reports in the lowest currency unit. Divide by 100 to display dollars, so that `"750"` is shown as $7.50.

**Parsed fields.** Costs can be grouped by workspace (`workspace_id`) or by `description`. Request the latter whenever the table needs a model or inference geography column.

**Nullable columns.** Both identifier columns must accept `null`. Spending in the default workspace arrives with no workspace ID, and dropping those rows would lose real usage and cost. API usage from playground in the Claude Console, like that of the legacy Anthropic Workbench before it, is not associated with any API key, and grouping by `api_key_id` does not change that.

**Service account joins.** A strict join against your own service accounts can discard valid rows. Usage from some Claude Managed Agents sessions is reported under a service account that Anthropic manages, with an ID of the form `svac_...`, and that account is not listed among the ones your organization creates.